When the goal is for any teammate to run one particular workflow in Claude Cowork and reach the same quality of result, that workflow is packaged as a skill, a folder of files and resources that Claude follows as a playbook. When a job calls for several of those skills together with connectors, delivered as a single package to install, the bundle is called a plugin.